**I believed code execution on the Claude API only bills for the moments when code is running. Any catches before I ship?**

Two rules break that assumption. Both belong to time-based billing, which applies when the request has the code execution tool but includes neither `web_search_20260209` (or later) nor `web_fetch_20260209` (or later).

First, execution time has a minimum of 5 minutes, so a very short run is still counted as 5 minutes.

Second, a request that includes files is billed for execution time even when Claude never calls the tool. The files are preloaded onto the container, which is why the charge applies without any code being run.

That time is tracked apart from token usage. Each organization has 1,550 free hours per month, and further hours cost $0.05 USD per hour, per container.